Suppose two people use the same iOS app, and the developer wants each to get different treatment when the app calls the Claude API from the device. The access tokens can't supply that distinction, since they carry no identity for the person, so the app has to implement it. This follows from the design of App Attest, which identifies the iOS or macOS app rather than its user.